**Q: I'm new to this repo. What do the evals look at for the lesson prep skill and the one that makes quick math checks?**

Each of those two skills in the GitHub repository anthropics/k12-teacher-skills has a single rubric file in the `evals` directory. For lesson prep, `k12-lesson-prep/rubrics/` holds `internalization.csv`, which scores the prep conversation and the teacher-only prep note. For the formative math checks, `k12-check-for-understanding/rubrics/` holds `math.csv`, which scores item quality, misconception-based distractors (wrong answer choices drawn from documented misconceptions) and the teacher guide. Pay attention to the folder when you load that second file, because `k12-lesson-plan-creation/rubrics/` also contains a file named `math.csv`, and that one is the subject-specific rubric for math lesson plans.